**Q: A colleague told me the "Ask the Company" agent in Claude Cowork won't work unless Snowflake is hooked up. Is that right?**

That's mistaken: the Snowflake connector is optional for this agent. You can build an "Ask the Company" agent, an internal agent that answers engineers' questions in plain English, with Confluence (through the Atlassian connector) and GitHub connected.

Snowflake adds the ability to query your data warehouse. It is the connector to add when people ask "how many" questions or "why did the metric move" questions. If your engineers want those answers alongside how-tos and ownership lookups, connect it in Claude Cowork. You control the permissions and access Claude has to it.